**Prompt caching and the resent conversation**

Prompt caching addresses a default behavior of agentic tasks on the Claude API: every turn sends the system prompt, the tool definitions and all prior turns again. The first turn of a 40-turn task therefore goes out 40 times, and the cost of a task rises with roughly the square of its turn count. Caching does not end this resending. It makes each resend cost a tenth as much or less, and the resent context processes faster.